# How to run the registry search step in Clinical Trial Forecast

These instructions are for a sub-agent of the Clinical Trial Forecast skill in Anthropic's anthropics/life-sciences repository. They apply only to runs with an outside registry route, meaning an allowed registry connector or allowed web_fetch.

**1. Read the queries.** The file registry/queries.json lists each group's queries. Every query carries params (condition or intervention, status, phase, study_type, and advanced_query in the registry's `AREA[...]` syntax) along with a ready-made api_url.

**2. With a connector, call its search tool.** Pass the same filters: the condition or intervention, the statuses, the phases and the date range from advanced_query. Ask for as many results as the group keeps, a number called its cap. When the connector cannot apply one of the filters, say so in the query's note.

**3. With web_fetch, fetch the api_url.** The address asks only for NCT ids (`fields=NCTId`), at most as many as the group keeps (`pageSize`), and the total (`countTotal=true`). The answer is JSON, and the values you need are at these paths:

```
studies[].protocolSection.identificationModule.nctId
totalCount
```

Stop after one page. The run keeps at most that many ids per group, so do not follow `nextPageToken`.

**4. Do not treat web_search as a substitute.** According to the skill, web_search alone cannot list a registry search completely. It is used for this purpose only when the brief says to build the list from web search, which happens in a run with no registry route.

**5. Record the outcome.** List only ids that appeared in a tool result. Write where they came from in `"source"` and the registry's total in `"total"`.